An export script at a landscaping firm walks through its Claude Managed Agents memory store a page at a time, sorts through query parameters, and saves its position to disk so that it can resume. The developer is about to adopt the `agent-memory-2026-07-22` beta header and wonders what carries over.

That header, added on July 2, 2026, changed two things the script depends on for this request:

```
GET /v1/memory_stores/{memory_store_id}/memories
anthropic-beta: agent-memory-2026-07-22
```

Results came back in a stable, server-defined order, and the `order_by` and `order` parameters were ignored. Any particular ordering now has to be applied in the script after fetching.

The saved position is a page cursor, and a cursor issued without the header is not valid with it. The developer discards the file and restarts from the first page.